**Usage tier (Claude API): what it does to the rate limit**

A usage tier is the level assigned to an organization that uses the Claude API, and it is what the organization's rate limit depends on. The tier belongs to the Claude API organization, so the rate limit is a matter of where that organization stands. The automatic progression covers Tier 1 through Tier 4. An organization that wants to understand its current rate limit should first identify which tier it is in.